`matter.md` is the per-matter summary file whose template appears in the matter-workspace skill of Anthropic's ai-governance-legal plugin (claude-for-legal repository). The template opens with a work-product header that differs by role, per the plugin config's `## Outputs`. Below the title come four fields:

```markdown
**Slug:** [slug]
**Opened:** [YYYY-MM-DD]
**Status:** active
**Confidentiality:** [standard / heightened / clean-team]
```

Six sections follow: Parties, Matter type, Key facts (2–5 sentences), Matter-specific overrides, Related matters and Notes on confidentiality.